A Claude API prompt passes 92% of an eval whose ceiling is 100%, so only 8 points remain to be won. With 25 cases run twice, the half-width of the paired-difference 95% confidence interval is about ±14 points, wider than any possible gain, so the eval lacks the resolution to guide the decision. Those 8 points are the headroom, and the ±14 is the noise floor. The same verdict applies whenever the noise floor is larger than the smallest improvement worth shipping, even if headroom is ample.